**Timeline: how Claude spread through World Wide Technology**

This sequence follows Anthropic's case study of World Wide Technology (WWT), a global technology solutions provider.

**Since 2023: executive AI plans.** WWT's CEO has asked every executive to own a plan for growing AI in their part of the business. About 50 leaders review progress every Monday morning. One consequence was a backlog, because requests for new tools kept arriving faster than IT could build them. Sellers and sales operations staff usually knew which tools would make their work easier, but they had to wait for IT to deliver them.

**February 2026: engineers start.** WWT began using Claude, and its engineers were the first adopters. By then Claude Opus 4.5 had already changed what those engineers expected from AI-assisted development, and WWT built an AI-native engineering summit around it.

**April, after the engineers' start: the whole workforce.** With engineering on board, WWT held a workforce AI summit that gave every employee Claude Cowork, Claude Code and Claude's premium models. Employees also received an environment in which to publish and host the applications they build. A business team with an idea no longer had to wait in IT's queue to see it working.

**At the time of the case study: about 9,000 monthly users.** Claude had a couple hundred users at WWT in its first month. That figure grew to about 9,000 employees a month, which made Claude WWT's most-used AI tool. The case study describes this adoption as bottom-up: the company handed out access and encouraged experiments, and employees found hundreds of uses, with quote preparation and customer research among them.